**Questions and answers: one weather prompt, streamed with Claude web search in Python**

*What turns an ordinary streaming call into one that can search the web?*

One entry in `tools` does it. With the Anthropic Python SDK and the Claude Messages API, the request looks like this:

```python
import anthropic

client = anthropic.Anthropic()

with client.messages.stream(
    model="claude-opus-5-6",
    max_tokens=1024,
    tools=[{"type": "web_search_20250305", "name": "web_search", "max_uses": 5}],
    messages=[
        {"role": "user", "content": "What is the weather like in New York City today?"}
    ],
) as stream:
    for text in stream.text_stream:
        print(text, end="", flush=True)
```

*What does the loop print?*

It prints the response text piece by piece as it arrives. In a sample run on `claude-opus-5-6`, the first words were "I'll check the current weather in New York City for you."

*Does the search need a second request?*

It did not in that run. A content block is one numbered part of a response, and a single stream carried all of them. Index 0 was the introductory `text` block, index 1 was the `server_tool_use` block for the search call, and index 2 was the `web_search_tool_result` block. The answer began in a `text` block at index 3, and the last block to close was index 17. The `stop_reason` was `"end_turn"`.

*The tool definition says `"max_uses": 5`. How many searches actually ran?*

The last `message_delta` event gives the count. Its `usage` object in the sample contained `"server_tool_use":{"web_search_requests":1}`, which means one search. The same object listed `input_tokens`, `cache_creation_input_tokens`, `cache_read_input_tokens` and `output_tokens`, the last of which was 510.